**Coming from managed load balancers, I expect TLS to renew itself. Same deal with the MCP tunnel's server certificate?**

It is not. In a Docker Compose deployment of MCP tunnels on Claude Platform (research preview), watching the server certificate's expiry and renewing it in time are your responsibility.

The renewal method follows your install method. With programmatic access, the setup component has a `renew-cert` command:

```bash
docker compose run --rm setup renew-cert --output=dir:/data
```

Without programmatic access, you use `openssl` to sign a new server certificate with the CA you already have and replace `data/tls.crt`; the CA registered in the Claude Console doesn't change. Run either procedure from inside the `mcp-tunnel/` directory, and do it before the current certificate expires.